The chain `client.files().download(file_id).await?.save_to(path).await?` in the Anthropic Rust SDK puts a file that Claude created onto disk. Its first half asks the Files API for the file identified by `file_id`, and its second half writes the content to `path`. There is one hazard: `save_to` overwrites `path`. For that reason the application should decide on the destination itself and should not use the name that the file carries.

```rust
client.files().download(file_id).await?.save_to(path).await?;
```

Like the rest of `client.files()`, this call works with no beta header.